While a client still owes the agent a tool result, the turn can't be over, even if the session reports that it has gone idle. Claude Managed Agents (beta, header `managed-agents-2026-04-01`) marks this state on the `session.status_idle` event, with a stop reason whose type is `requires_action`. An async tools client written in Python checks for it and moves to the next event rather than leaving its loop:

```python
for event in stream:
    if event.type == "session.status_idle":
        if event.stop_reason.type == "requires_action":
            continue  # A call is waiting on this client
        break
```